**Telling the MCP Registry what kind of package a server ships as**

To declare whether a Model Context Protocol (MCP) server is distributed as an npm, PyPI, NuGet or Cargo (Rust) package, the author writes `"npm"`, `"pypi"`, `"nuget"` or `"cargo"` respectively into the package's entry in `server.json`. That value goes inside an item of the `packages` array, not at the top level of the file, and the field that holds it is `registryType`. The MCP Registry is still in preview. An entry for a Rust crate:

```json
{
  "registryType": "cargo",
  "identifier": "widget-mcp",
  "version": "0.3.0",
  "transport": { "type": "stdio" }
}
```